Priya builds a research assistant for a logistics firm, using a lead agent that hands subtasks to helpers. Her manager wants to know whether telling the agents about time actually shortens runs, and she needs a fair comparison.

The Claude Cookbook notebook "Multi-agent teams under latency pressure and budgets" (published September 18, 2026; Python, Messages API) provides one. Its `run_team` function runs one of three separate arms:

```python
await run_team(question)                              # stock prompts, no clock
await run_team(question, latency_pressure=True)       # clock line + time-matters sentence
await run_team(question, latency_budget_seconds=600)  # clock line with budget, no sentence
```

The arms never mix. Passing both pressure and a budget raises a `ValueError`, as does a budget below 1, since the value is in seconds. The notebook defaults to `claude-fable-5-1`. The approach has not been fully tested on Claude Opus 5 and earlier models, so the effect may vary there.